Inside a throwaway virtual machine, Oksana wants Claude Code in VS Code to run without stopping for approval. She set `claudeCode.initialPermissionMode` to `bypassPermissions`, but each conversation opens in Manual and asks as usual, and the option isn't in the mode indicator either.

Bypass permissions is the permission mode that runs everything without asking, with a few exceptions, and it is meant only for isolated containers and VMs. The Claude Code VS Code extension requires the **Allow dangerously skip permissions** toggle in the extension settings before it permits this mode. While the toggle is off, the mode is hidden from the indicator, and a `bypassPermissions` value from `claudeCode.initialPermissionMode` or from `permissions.defaultMode` starts the conversation in Manual. Oksana needs to turn the toggle on.

Auto has a similar fallback: whichever source selects it, the conversation starts in Manual when auto mode isn't available.